Elena, an engineering manager, is writing a short tip sheet for her team on asking for Slack summaries. She worries that an open-ended request would give people an answer they have no easy way to verify, and she wants a rule for wording requests well.

For one-off recaps in Claude Tag, the rule is to bound the work. A good prompt names a time window, one thread, or a grouping, so the summary comes back in a shape the reader can check. Her tip sheet can show three examples:

```text
@Claude catch me up on this channel since Monday.
```

```text
@Claude what got decided in this thread, and what's still open?
```

```text
@Claude summarize what I missed last week, grouped by topic.
```

The first uses a time window, the second sticks to one thread, and the third asks for a grouping. All three work in any channel Claude is in.